**Q: We run on Claude Platform on AWS. Can I just switch off Anthropic's human review of safety findings without adopting anything else?**

Not on that platform. On Claude Platform on AWS, the only way to turn off Anthropic Human Review is to use Enterprise Frontier Safeguards (EFS). Claude Models on Google Cloud (Anthropic managed) follows the same rule.

Anthropic Human Review is the process in which approved reviewers at Anthropic examine what automated safety monitoring finds in prompts and responses. EFS lets you bring your own storage and do your own review. A workspace that uses EFS always has Anthropic Human Review off, and your team gets a Safety Case to review instead.